**HPLC field mapping in the instrument-data-to-allotrope skill**

The instrument-data-to-allotrope skill in the Bio-Research plugin (anthropics/knowledge-work-plugins) includes a field classification guide that maps seven chromatography (HPLC) fields to Allotrope Simple Model (ASM) fields:

| Instrument field | ASM field |
|---|---|
| Sample ID | `sample_identifier` |
| Injection Volume | `injection_volume` |
| Retention Time | `retention_time` |
| Peak Area | `peak_area` |
| Peak Height | `peak_height` |
| Column Temp | `column_oven_temperature` |
| Flow Rate | `flow_rate` |

These pairings are derived from the Benchling allotropy library, and the guide names the parser code for the specific instrument as the authoritative mapping.